**Session statuses in Claude Managed Agents**

A Claude Managed Agents session, one run of an agent, has four statuses. `idle` means waiting: sessions created without `initial_events` start there, and a run that finishes returns there. The others are `running`, `rescheduling` and `terminated`, the last meaning an unrecoverable error or an archived session. The value is read from `.status` on `GET /v1/sessions/$SESSION_ID`. Archiving is not allowed while a session is running, so the session must be interrupted first.